**Q: Which scopes do I look at for viewing and editing roles in Zoom Phone? I want to list them, open one, and change it.**

Three granular OAuth scopes line up with those steps in the Phone Roles table of the Zoom plugin's scopes reference, part of Anthropic's knowledge-work-plugins repository. List phone roles uses `phone:read:list_roles`, Get role information uses `phone:read:role`, and Update a phone role uses `phone:update:role`. The List phone role targets endpoint shares `phone:read:list_roles` with List phone roles. Each scope ends in `:admin` or `:master`, so the `:admin` set is:

```
phone:read:list_roles:admin
phone:read:role:admin
phone:update:role:admin
```